A marketing director realizes that her team now starts many jobs with AI agents and spends its hours checking results. Writing next quarter's role descriptions, she looks for a way to describe the shift.

Eric Liu, a product manager at Notion, offered one when Anthropic asked him how Notion would change over the next six months as a result of External Agents, the feature Notion built on Claude Managed Agents. He framed it this way: "how can humans become the reviewers of agentic work rather than directly the doers?" Agentic work here means work carried out by agents. Liu posed it as a question, and added that he thinks the paradigm applies to a lot of AI. For Notion, he tied it to plans for more version control and humans in the loop.